Suppose a hook meant to catch `git push` never fires in the Claude tab of Claude Desktop on 3P. Check whether it has an `if` that names the shell command, like `Bash(git push *)`, since such hooks are not run in that tab. Move the filtering into the script: remove `if`, leave the matcher as `Bash`, and inspect `tool_input.command`. Any logic in the script that reads the tool name should expect `mcp__workspace__bash`.